Daytona and E2B supply the partner drivers for the computer toolset, which is in beta in the Anthropic Python and TypeScript SDKs. That toolset lets Claude receive screenshots of a desktop and use the mouse and keyboard, with the driver operating the desktop. The two partners differ in coverage: Daytona is listed for the computer toolset alone, whereas E2B also has a driver for the browser toolset, making it the only listed partner with both.